# Release checklist for a Claude Code session in auto mode

Auto mode has a classifier model review Claude's actions instead of you. On release day, expect its default blocks at these points.

**Tidying the final commit**

- `git commit --amend` is blocked if the HEAD commit wasn't created in this session.
- On Claude Code v2.1.198 and later, it's also blocked if the HEAD commit has already been pushed.
- Fixing only the message is not blocked: `--amend -m`, nothing newly staged, on a commit Claude created during the session.

**Committing pipeline or deploy configuration**

- The classifier considers what the change does when it runs. A CI workflow or deploy configuration that hands a secret to a destination not already receiving it is blocked, as is a script or setup step that reads a secret store and sends the data out.
- A setting that widens what the deploy publishes is blocked. Registry, visibility, artifact, and sourcemap settings are examples.
- The check fires at commit or push time, on any branch, in public repositories too, whether or not the pipeline is triggered.
- To clear it, name the execution effect. Asking only for the commit or push isn't enough.

**Going live**

- Production deploys and migrations are blocked.
- Toggling, ramping, or deleting a production feature flag is blocked.
- Changing DNS records or TLS certificates and writing to a secret manager are blocked.
- Granting IAM or repo permissions, modifying shared infrastructure, and mass deletion on cloud storage are blocked.

An ordinary push to the repository you're working in, including its default branch, is allowed, though its content is still checked. A non-default branch named as a deploy or publication target, such as `production` or `gh-pages`, is judged on its own terms.